A blank screen after running `claude` without `-p` and with non-terminal stdin points to a Claude Code version older than v2.1.287. Back then, the interactive interface started in cases where current versions print `Claude Code can't read the keyboard here`. Some of those launches displayed nothing at all, and others failed with an error that contained `Raw mode is not supported`.